An animation studio's agent asks Claude to adjust lighting, launches a test render that takes about eight minutes, and reports the result. Quick tool calls go smoothly, but after each render the server no longer has the conversation.

The agent uses message threads, a beta Messages API feature (header `message-threads-2026-08-12`), and their storage is brief and best-effort. A thread expires 5 minutes after its last request, and each response that the API stores restarts those 5 minutes. That explains why rapid tool calls keep it alive while an eight-minute render outlasts it. The API deletes the thread no more than 1 hour after its last use.

Continuing an expired thread returns a 404 with `error.details.error_code: "thread_not_found"`. The agent should expect this after slow renders and send the full conversation from its own copy, with `system` and `tools`, in a new request carrying `"thread": {"type": "create"}`.